**Choosing a skill in the ActVox plugin**

The ActVox plugin in the Claude marketplace has four skills for working in an ActVox workspace. The marketplace listing describes each by what the user wants, so the choice follows from the request.

*Does the user want a written document saved as an ActVox page?* That is the job of actvox-document. It covers a brief, memo, report, plan, PRD (product requirements document), meeting summary or research document. The skill researches, structures the material and writes the page through the actvox MCP (Model Context Protocol) server.

*Should the page hold something interactive?* For an interactive chart, calculator, dashboard, comparison or other HTML block on an ActVox page, the match is actvox-html-page. It builds one self-contained interactive_html block and checks that the block renders.

*Is the request about the shape of the workspace itself?* Setting up or reorganizing a workspace for a team, a project or a client belongs to actvox-team-setup. The elements it deals with are sections, a task board, a status page and ACTVOX.md. It interviews the user before anything else and then proposes an exact structure.

*Is it a request to read or update what the workspace holds?* The skill named actvox covers pages, databases, comments, files or assigned tasks. It also uses the actvox MCP server. It looks before it changes anything, and it writes only when the user asks.

By these descriptions, a meeting summary points to actvox-document, a calculator to actvox-html-page, a new client workspace to actvox-team-setup and a question about an existing comment to actvox.